**Of the platforms that support Claude's memory stores, is there an odd one out on headers?**

There is exactly one: Amazon Bedrock. Memory stores are a beta feature of Claude Managed Agents that lets an agent retain information between sessions, and four platforms support them. The required beta header for memory store requests splits three to one:

| Platform | Header for memory store requests |
| --- | --- |
| Claude API | `agent-memory-2026-07-22` |
| Claude Platform on AWS | `agent-memory-2026-07-22` |
| Claude Models on Google Cloud (Anthropic managed) | `agent-memory-2026-07-22` |
| Amazon Bedrock | `managed-agents-2026-04-01` |

Don't send `agent-memory-2026-07-22` on Amazon Bedrock. On the other three platforms, a memory store call that carries both headers returns a 400 error.